**Compacting before the first request or after the final message (Ruby)**

A tool run in the Anthropic Ruby SDK's beta tool runner can open or close with a compaction, meaning a summary that replaces its messages. Scheduling one before anything is sent makes it request number one, except when a turn is paused. Scheduling one during the final turn produces the compaction, after which the runner stops. Code that steps with `#next_message` receives the last message only when the run is already over, so it needs an extra `#next_message` call after scheduling. The scheduling method, under the `compact-2026-09-04` beta, is `#compact_before_next_turn`.

```ruby
# after receiving the last message
runner.compact_before_next_turn
runner.next_message
```